**Q: Setup tokens expire, right? Can I just let ours run out now that the Claude Enterprise MCP tunnel is installed?**

Don't wait for expiry. Until a setup token is revoked or expires, whoever holds it can add or revoke a certificate authority (CA) on the tunnel. A forward proxy that intercepts TLS can read any setup token, which adds to the places where the token may be seen.

Revoke any setup token as soon as setup passes. An Owner does this under **Setup tokens** on the tunnel's page, so ask one if you don't have that role. A running install doesn't need the token. Check the tunnel's CAs as well, because revoking a token doesn't remove a CA that it added.